Late in the month, Claude stops taking work from Marcus, a marketing copywriter whose agency uses Claude Enterprise. His colleagues are still working normally. He assumes the service is down, leaves his task where it is, and expects it to run by itself once things recover.

What Marcus has hit is his spend cap, the monthly limit on his own usage. When a Claude Enterprise member reaches their cap, their usage is paused. A pause is not an outage, and no work is queued to run later, so nothing he was attempting will complete in the background.

Two events can lift the pause. His limit resets with the new month, or a request for more is approved. Until one of those happens, he can't use Claude beyond the cap. With a deadline this week, Marcus should ask for more through the in-app prompt instead of waiting.